While comparing notes, two developers on a product-description generator disagree. One says that holding their own encryption key means a breach of contract terms could never leave records outside that key. The other isn't sure, particularly because their company signed its own agreement with Anthropic.

The second developer's doubt is justified. With customer-managed encryption keys (CMEK) on Claude Platform, Anthropic may preserve specific records under Anthropic-managed encryption for violations of Section D.4 of its Commercial Terms of Service. The same holds for equivalent terms in a customer's other applicable agreement with Anthropic, so a separate contract doesn't remove the case. It is one of three narrow cases, alongside legally required retention and exigent risk of serious harm.

The pair should read Section D.4, at https://www.anthropic.com/legal/commercial-terms, or the equivalent terms in their agreement.